Five kinds of doubt in cease-and-desist work are meant to reach an attorney rather than be settled silently: infringement, confusing similarity of a mark, substantial similarity of a work, whether a claim is colorable, and whether sending is safe. For each, Claude is told to flag the issue for attorney review, lay out the factors on both sides, and record that it is uncertain. The rule applies the practice profile's `## Decision posture on subjective legal calls` and appears in `/ip-legal:cease-desist`, a skill of the ip-legal plugin in Anthropic's claude-for-legal repository.